Elena has two proposals for MCP Apps, the official Model Context Protocol extension for interactive user interfaces. One adds a new optional capability to the specification, and the other would break existing apps. She wants to know how much approval each needs before investing time.

The MCP Apps Working Group applies graded decision rights. Technical design inside its scope is settled by WG consensus alone. An additive spec change, like her first idea, needs WG consensus and then Core Maintainer approval. A breaking or fundamental spec change, like her second, needs WG consensus, then Core Maintainer approval, plus wider review. If a proposal would expand the group's scope, Core Maintainer approval is required. Elena can expect her additive change to pass two stages and her breaking change to face the extra wider review on top.